Dmitri maintains an SDK for the Model Context Protocol (MCP). His habit is to wait until the specification text is frozen before writing any code, and last time he found a sentence with two possible readings too late for anyone to reword it.

MCP's release cycle asks SDK maintainers to start earlier. Implementation should begin as soon as a SEP, a proposal voted on by the Core Maintainers, is accepted. When the work exposes an ambiguity in the specification, the maintainer should report it to that SEP's author and sponsor while fixes can still be merged.

The freezes explain the timing. Between soft freeze (2.5 months before release) and hard freeze (1 month before), bug fixes, polish, and clarifications within the frozen scope can still be merged. After hard freeze, only critical fixes change the specification.